**Q: Are `Vertex\Client` and `GoogleCloud\Client` just the old and new names for the same thing in the Anthropic PHP SDK?**

They are two separate clients for two separate offerings. Claude Models on Google Cloud comes in a Google managed form and an Anthropic managed form, and the Anthropic PHP SDK has one class for each.

For the Google managed offering, use `Anthropic\Vertex\Client` and create it with the static constructor `::fromEnvironment()`. For the Anthropic managed offering, use `Anthropic\GoogleCloud\Client`, which is in beta.

Choose by who manages the offering that you use. If it is Google managed, `Anthropic\Vertex\Client` is the class for your PHP code.